**A user just asked our internal help bot, "does this Claude model support structured outputs?" The bot has a model comparison table in its notes. Is answering from that good enough?**

A static table of Claude models is a cached snapshot. For a live answer, have the bot query the Models API, which reports a model's capability data directly. The same goes for questions about context window, maximum output tokens, and support for thinking, vision or effort.

With the Python SDK, the lookup is short:

```python
m = client.models.retrieve("claude-opus-4-8")
if caps := m.capabilities:
    print(caps.structured_outputs.supported)
print(m.max_input_tokens, m.max_tokens)
```

Here `max_input_tokens` is the context window and `max_tokens` is the output limit. The `if` guard is there because `capabilities` can be `None`.